# How to work out the retention path for Covered Models on Microsoft Foundry

Covered Models are models with their own retention rule: 30-day data retention is required unless you qualify to use them with zero data retention (ZDR). Follow these steps before using one through Claude in Microsoft Foundry.

1. **Set aside your Claude Console organization.** If you have one, its data retention settings have no effect on calls made through Foundry. That includes every kind of ZDR the organization may hold.

2. **Look at the Azure subscription you will use.** Legacy zero data retention (Legacy ZDR) is off on Foundry unless Anthropic has turned it on for that specific subscription. ZDR on a different Azure subscription doesn't transfer to it.

3. **Treat qualification as its own question.** Finding Legacy ZDR on the subscription doesn't settle the matter for Covered Models. Ask your Anthropic account team whether you qualify to use them with zero data retention.

4. **If you will use 30-day retention, pick the right instructions.** On Foundry, follow the support article "Data retention practices for Covered Models" at https://support.claude.com/en/articles/15425996-data-retention-practices-for-covered-models. Don't follow the Claude Console steps.

Two outcomes are possible:

| Situation | Retention for Covered Models on Foundry |
|---|---|
| You qualify to use them with zero data retention | The 30-day requirement doesn't apply |
| You don't qualify | 30-day retention is required; follow the support article |